The keys under `properties` in the `input_schema` of a Claude Managed Agents (beta) custom tool are its property names, and each must be 1–64 characters long. The permitted characters are letters, digits, underscores, dots, and hyphens. That differs from the rule for the tool's own `name`, which runs to 128 characters but has no dots. All three keys below are valid.

```json
{
  "type": "object",
  "properties": {
    "order_id": { "type": "string" },
    "ship.region": { "type": "string" },
    "line-count": { "type": "string" }
  }
}
```